Every request from a garden-center plant advisor on `claude-fable-5-2` gets the current time stamped into its system prompt. Retries after refusals are rebuilt from scratch, so the stamp changes and the credit is lost. A few other retries lose it over settings.

Under fallback credit (beta, `fallback-credit-2026-07-01`), the `reason` in `usage.fallback_credit` separates the two problems, and both are fixed by editing the retry body within the token's 5 minutes.

`body_mismatch` means that a field, a message or a beta differs from the refused request. Here `system` must be restored to its original value. When the difference is an assistant message added for the retry, leaving that message out is the fix. Key order and whitespace don't matter, because the API compares parsed requests.

`variant_fields_present` means that the fallback model doesn't accept some settings. Remove the fields listed in `remove_to_redeem` and resend with the `fallback_credit_token`.